Seven parts of the Claude API became reachable through native AWS endpoints on May 11, 2026: tool use, code execution, Agent Skills, Claude Managed Agents, the Message Batches API, the Files API, and the full Messages API. Anthropic managed the underlying infrastructure, while AWS supplied the billing and IAM handled authentication. The product that combined these pieces is named Claude Platform on AWS.